The Security posture request in Claude Platform's Compliance API uses the `GET` method against `https://api.anthropic.com/v1/compliance/organizations/{organization_id}/security_posture` and returns that organization's evaluated security controls. This cURL call sets two headers, one for the Compliance Access Key and one for the API version:

```bash
curl --fail-with-body -sS \
  "https://api.anthropic.com/v1/compliance/organizations/91012d09-e48b-438e-a489-1bebfd8fa6f9/security_posture" \
  -H "x-api-key: $ANTHROPIC_COMPLIANCE_ACCESS_KEY" \
  -H "anthropic-version: 2026-10-21"
```

Replace the UUID in the path with the `uuid` of the linked organization to read.